An aerial photography business keeps its code in folders like `Flight_Logs`, and the developer plans to reuse that style for the instruction packages handed to Claude. For a general-purpose package, the draft label is `claude-tools`.

Both choices break the rules for Agent Skills. The `name` field in a Skill's `SKILL.md` frontmatter may use only lowercase letters, numbers and hyphens, which rules out the capitals and the underscore in `Flight_Logs`. The field also cannot contain the reserved words `anthropic` or `claude`, so names such as `claude-tools` and `anthropic-helper` are to be avoided. The maximum length is 64 characters. A valid replacement for the flight log Skill looks like this:

```yaml
---
name: summarizing-flight-logs
description: Summarizes drone flight logs. Use when the user uploads or mentions flight logs.
---
```

The general-purpose package gets a new name describing its actual activity, with neither reserved word in it.